**Q: Any way to see if people actually use my plugin from Anthropic's directory, or if it's throwing errors for them?**

Yes, check the **Usage** tab. Open the published plugin from **Submissions** in the developer portal at claude.ai/directory/manage and go to that tab. It shows four things about the plugin: installs, versions, runs, and error rates.

Installs and runs answer your first question about whether people use it, and error rates answer the second. This usage tracking is for published plugins, meaning ones that have gone live in the directory.